**Questions a team asks before adopting Resumable Messages**

These answers cover Resumable Messages, which is in beta on the Claude API (header `resumption-2026-10-08`) and supports models including `claude-opus-5-6`, `claude-sonnet-5-6` and `claude-haiku-5-5`. The feature continues an unfinished turn by sending a resumption token in a follow-up request.

*Should we budget per turn or per request?*
Plan for turns that span multiple requests. Resumable Messages has dedicated pricing rules for billing those requests. Each retry that the API serves is billed and generates new output, so repeated retries add to the cost.

*Can we store a token and use it whenever we like?*
No. A resumption token is bound by a lifetime limit and a size limit. Retrying an earlier resuming request works only until its token expires, and an expired token returns a 400 `invalid_request_error` with the code `resumption_token_unusable`. The API does not restart the turn for you when it can't resume.

*Does a refusal end the turn for good?*
Not necessarily, since fallback lets a different model pick up the refused turn. If you instead ask Claude to continue with a new `user` message after a refusal, don't run the turn's tool calls. Send error results for them at the start of that message.

*Can we resume the first request of a turn after a dropped connection?*
You can't, because a token arrives only at the end of a response. Use the error recovery steps for streaming messages in that case.

*How do we tell Anthropic about a response that looks wrong?*
Find the request ID of the unexpected response and send it to support.